**Q: I'm drafting my first protocol. A colleague told me we can screen out people who don't speak much English. Is she correct?**

She is mistaken, as far as the NIH-FDA Phase 2/3 clinical trial protocol template is concerned. Section 5.2 Exclusion Criteria states: "Limited English proficiency cannot be an exclusion criterion." Exclusion criteria, in the template's definition, are characteristics that make an individual ineligible for study participation, so a protocol written from the template should not put limited English proficiency on that list. The template is the one included in the clinical-trial-protocol skill in Anthropic's anthropics/healthcare GitHub repository, and it is a suggested format for NIH-funded trials conducted under an FDA Investigational New Drug or Investigational Device Exemption application.